A typo left a freelance developer with two setups for a wedding-seating planner: the one he meant to create, and a stray duplicate he wants gone entirely. Before removing it, he wonders whether anything could block the cleanup.

One condition applies. In Claude Managed Agents (beta, under `client.beta()` in the Anthropic Java SDK), an environment is the configuration that sessions are started on, and it can be deleted only if no sessions reference it. He never started a session on the duplicate, so this call is available to him:

```java
// Only if no sessions reference the environment
client.beta().environments().delete(environment.id());
```

Had a couple's planning session been tied to it, deletion would be ruled out. The alternative then is `client.beta().environments().archive(environment.id())`, which makes the environment read-only and lets existing sessions continue.